Over two years, Oleg's platform team turned their review guidelines into a link directory, with a reference attached to nearly every rule. After the latest batch of additions, automated reviews stopped honoring the file.

The reviewer is Code Review, the Claude Code feature for GitHub pull requests, and the file is `REVIEW.md`, which holds a repository's review instructions. Code Review skips a `REVIEW.md` that carries more than 64 Markdown links. The **Claude Code Review** check run signals this with the words "they link to a file this pull request modifies, or carry more links than the review checks".

Oleg counts 71 links, so the fix is to cut them to 64 or fewer. The same message also covers a malformed link and a link to a changed file, so he checks those too, along with any files his root `REVIEW.md` includes.